**Scheduled coding jobs continue after a sign-out**

The platform team at a weather-data startup signs a backend engineer out of Claude during a security incident. The next morning, a developer on the team finds that the engineer's scheduled job started a new session overnight, and another began on a GitHub event.

In Claude Enterprise, the beta Admin API request `POST /v1/organizations/users/{user_id}/sign_out` leaves Claude Code cloud sessions running, whether they run on Anthropic's infrastructure or in a self-hosted environment. Work in progress when the request is sent, or starting soon after, can fail, but the session continues. The person's routines that run on a schedule or on GitHub events keep starting new sessions.

Switching to the **Sign out everywhere** action in claude.ai changes nothing here, since it leaves these running too. The team's incident runbook should list cloud sessions and routines as items that the sign-out does not cover.